**Why do the Linked billing settings have two token files? My identity provider issues both JWTs, so surely `CLIENT_ASSERTION_FILE` and `ANTHROPIC_IDENTITY_TOKEN_FILE` can share a path.**

Usually they can't, because the two JWTs usually need different audiences. Linked billing, in beta on the Claude API, uses them for separate jobs:

- The **client assertion**, in the file that `CLIENT_ASSERTION_FILE` names, authenticates requests to `auth.claude.com` and is issued for your OAuth app's **Expected audience**.
- The **federation JWT**, in the file that `ANTHROPIC_IDENTITY_TOKEN_FILE` names, is part of the operator service account's federation settings, which SDK and CLI calls use.

Store them in separate files and point each variable at its own path.